# Reference: where each kind of evidence belongs in a hill-climb flow directory

An eval hill-climb of a Claude-powered app keeps its record in a flow directory, `.claude/hillclimb/<flow>/`. The governing rule is that `report.html`, `narrative.md` and the `vN/` files (one directory per variant) must be enough to check any number behind a recommendation, without the chat history.

| Evidence | Location | Note |
|---|---|---|
| Per-row metric | The rows, the status table and the report | On record before a variant is recommended |
| Newly invented metric | The runner's grader, then `metrics` in `_state.json` | Rebuild the report and status table afterward |
| Cross-case aggregate, such as inter-rep consistency | Per-variant comparison table in `metrics.md` | Rendered by the full viewer |
| Additional reps (repeat runs) | Appended to the variant's `results.jsonl` | Append to baseline's file too, for fairness |
| Doubt about a model-as-judge score | `suspicious` in that round's `summary.json` | Warning badge in the full viewer |

**New metrics.** A figure that exists only in a scratch script cannot pick the winner. Once it alters the choice of variant, it moves into the grader so that every row has it.

**Extra reps.** Narrowing an interval needs no new round directory. The report is recalculated from the rows present, so appending and rebuilding is sufficient.

**Judge doubts.** After an implausible jump, a few outputs are inspected by hand to see whether the judge is responding to a surface pattern that the change introduced. The concern is stored as a single line, shown here without the file's other fields:

```json
{
  "suspicious": "large jump after adding bold headings; judge may reward formatting"
}
```